Fonts that cost nothing and come under open licenses, together with the CSS for using them, are available through a Claude marketplace plugin made by "system operator". Anthropic verified is the label shown on that plugin's listing. The plugin is called OnlyFonts, and someone looking for it among the plugins on claude.com will find it under the path /marketplace/plugins/onlyfonts.